**Our admin just accepted the terms for ZDR on Amazon Bedrock. Once Anthropic approves us, does that mean our customers are cleared and I can opt in right away?**

No, Anthropic's approval applies to your AWS account and says nothing about your end customers. Before opting the account in to zero data retention (ZDR), make sure that you have checked eligibility and marked each eligible end customer, that all ineligible traffic has left the account, and that Anthropic has approved the account.

Approval may arrive a few minutes after the terms are accepted. If over an hour passes without it, get in touch with your Anthropic account team.